**Making, reading and changing vaults from Python (beta)**

Adding a vault is a POST to /v1/vaults, and enumerating vaults is a GET on that same path. Once a vault ID is known, a GET to /v1/vaults/{vault_id} reads the vault and a POST to it changes the vault. The enumeration yields `SyncPageCursor[BetaManagedAgentsVault]`, while each of the other three requests yields a single `BetaManagedAgentsVault`. In the Anthropic Python SDK these beta operations are named `create`, `list`, `retrieve` and `update`, and they sit on `client.beta.vaults` of an SDK client.

```python
changed = client.beta.vaults.update(vault_id, **params)  # params: keyword arguments
```